**Q: No auth on my MCP server. Can state handles just be an incrementing counter?**

No. Without authentication there is no auth context to check, so SEP-2567 (created 2026-03-11) treats the state handle, the ID that your Model Context Protocol server mints for cross-call state, as a capability token. Possession is all the server can verify. The SEP's guidance is that such a handle should be:

- generated with at least 128 bits of cryptographically secure entropy, for example a UUIDv4 or 22+ characters of URL-safe base64;
- never derived from predictable inputs;
- given a bounded lifetime.

This matches the practice for "anyone with the link" share URLs and password-reset tokens. Anyone who obtains an exposed handle has access for its lifetime, so size that lifetime accordingly.